Priya builds web front ends, and every time Claude Code starts her development server the session sits waiting on a command that never finishes. Her workaround is a second terminal window kept open only for the server.

Background commands in Claude Code address this situation. Version 1.0.71 (August 7, 2025) added them: pressing Ctrl-b ran any Bash command in the background so that Claude could keep working. The release named dev servers and tailing logs as good uses, so Priya can press Ctrl-b on the server command and let Claude continue with her code.

A related change came in version 2.0.19 (October 15, 2025), which moved long-running bash commands to the background automatically instead of killing them, customizable with `BASH_DEFAULT_TIMEOUT_MS`.